**What does the countdown look like as a federated Claude API token nears expiry? I'm writing our runbook and need to know when a failure turns into an error.**

The Anthropic SDK caches the access token it gets from Workload Identity Federation and renews it in two tiers:

- **Expiry minus 120 seconds, advisory refresh.** The SDK attempts a new exchange. If the token endpoint is unreachable, it keeps serving the cached token, which remains valid for roughly 90 more seconds.
- **Expiry minus 30 seconds, mandatory refresh.** If the exchange fails here, the result is an error, because the cached token is too close to expiry to be safe.

For the runbook, the 30-second mark is the point where a failed exchange surfaces as an error.